# Worked example: confirming an edit with the MCP Inspector

A developer has written a Model Context Protocol (MCP) server with the Python MCP SDK. It has two tools: `read_doc_contents`, which reads a document, and `edit_document`, which modifies one. She wants to know whether an edit actually takes effect, and she uses version 2 of the MCP Inspector, the SDK's browser-based testing tool, already connected to her server.

**First call: read.** In the Tools tab she selects `read_doc_contents`, types `deposition.md` into the `doc_id` field, and clicks Execute Tool. The inspector displays the success status together with the data the tool returned. She checks both and notes the document's current text.

**Second call: edit.** Next she selects `edit_document`, fills in its inputs to change part of `deposition.md`, and clicks Execute Tool again. The result indicates success.

**Third call: read again.** To see the change for herself, she goes straight back to `read_doc_contents`, enters the same document ID, and executes it. She compares the returned text with what she noted earlier to confirm that the edit was applied correctly.

The third call is a meaningful test because the inspector maintains the server's state from one tool call to the next. An edit made by `edit_document` persists, so the later read operates on the modified document. Running several tools in sequence this way is how the inspector verifies complex workflows, where one tool's result depends on what an earlier tool did.